After watching several models pass short coding tests and then drift on longer jobs, a technical buyer asked what a demanding customer looks for. Lance Braunstein, CTO at the trading firm Optiver, gave his answer in Anthropic's case study on Optiver, where consistency is named as what set Claude apart. "Plenty of models can do any individual step in this pipeline," Braunstein said. "Far fewer will do fifteen steps in sequence and still be right at the end, and that's what long-horizon engineering work demands." Optiver has a second criterion: it values output that flags uncertainty over a plausible guess. The reason lies in exchange connectivity, the software linking Optiver to exchanges, where a mistake that slips through review reaches the market.